**How many people at Salesforce actually use Claude? Is it just the engineers?**

It goes well beyond engineering. Anthropic's Salesforce case study, titled "Re-engineering how a global enterprise builds itself" and originally published Oct 26 2026, reported that more than 60% of Salesforce's 83,000 employees used Claude. The same study said the company was making two Anthropic products, Claude Code and Claude Enterprise, available to all of its developers and knowledge workers as its preferred AI assistant and productivity tools. The 60% figure describes usage at the time of publication, and the study described the company-wide availability as something Salesforce was still carrying out.